A break in enrollment leaves the recorded history where it was. Take an organization that stops using Access Transparency for a while and then returns. During the break, its entries all remain and its verifier can call the usual Compliance API endpoints, such as `GET /checkpoint`, to read them and the log's signed commitments. After re-enablement, the very same log carries on. That is how the Access Transparency transparency log (beta) treats disenrollment.